# Help desk script: user skills in Claude Desktop on 3P

Use these replies for tickets about Claude Desktop on third-party (3P) where the administrator lets users add skills and plugins.

**Ticket: "The Add menu has nothing for skills."**
Reply: In Claude Desktop 19.39161.1 or later, the **Add** menu on the **Plugins** page has no skill-specific entries. Pick **Create a plugin** or **Upload plugin**. Asking Claude to save a skill also works.

**Ticket: "My skill isn't on my other computer."**
Reply: Extensions you add are kept in your local data directory and apply to just that device.

**Ticket: "I saved over a working skill."**
Reply: On 20.10192.0 or later, open the skill's **Files** tab and choose **Roll back**. Each save of a skill or uploaded plugin leaves the previous version on the device. Claude Desktop retains at most 20 earlier versions per skill or plugin, and fewer when they exceed 1 GB. Before 20.24353.0 that size limit was 200 MB.

**Ticket: "I deleted the skill. Can I roll back?"**
Reply: No. Deleting a skill or plugin also deletes its earlier versions.

**Ticket: "One plugin asked me to confirm and another didn't."**
Reply: From 20.10192.0, Claude Desktop skips the question for a user plugin that starts nothing on the device by itself, for example one containing only remote MCP servers and skills that don't pre-approve tools with `allowed-tools`. It does ask when it can't determine what a plugin starts, such as when it can't read the files beforehand. On 20.3155, it skips the question for an uploaded plugin with only text and nothing able to run code or give Claude a tool.